**Before I write the deserializer: what does a successful security posture response look like?**

A 200 from the Compliance API's `GET /v1/compliance/organizations/{organization_id}/security_posture` has five top-level fields: `comments_status`, `controls`, `evaluated_at`, `organization_id` and `type`, which is always `"security_posture"`. `controls` is a single unpaginated list. Here is the example control for single sign-on, with its `attestation` object left out:

```json
{
  "id": "sso_enabled",
  "current_value": "On",
  "desired_state": "On",
  "display_name": "Single sign-on (SSO)",
  "rating": "passed",
  "section": "identity_access",
  "setting_name": "sso_enabled",
  "status": "passed"
}
```

Here `id` and `setting_name` share the value `"sso_enabled"`, but `setting_name` is nullable, as are `current_value`, `desired_state` and `attestation`. A control can also be absent from the list, which is not a pass.